Marta is building an MCP (Model Context Protocol) server for a hotel booking system. Partway through a task, it has to send the Claude Code user to a browser sign-in page, and she needs to know whether the client accepts that kind of request.

The mechanism is elicitation, where a server asks the user for input mid-task. Form mode shows fields in a dialog, and URL mode offers to open a link in the browser. Her server learns which modes it can request from the client capabilities Claude Code sends on connecting. This declaration allows both:

```text
elicitation: {form: {}, url: {}}
```

Claude Code sends it on connections using protocol revision 2026-07-28. From Claude Code v2.1.287, it also sends it on revision 2025-11-25 and older to stdio, `sse`, `http`, and `ws` servers in a user's Claude Code MCP configuration. Other connections on those earlier revisions get form mode only.